Three steps clear `maximum of 2 non-archived certificates` from the setup log of a Claude Enterprise MCP tunnel:

1. **Make room:** With an Owner, revoke an unused certificate.
2. **Continue the setup:** If you removed the install whose setup failed, add the cluster or host again. Otherwise, run setup again.
3. **Confirm the fix:** Test the tunnel with a tool call.

Revoke only a certificate authority (CA) that is unused. Any install still using a revoked CA fails requests immediately, until an Owner adds the CA again or you replace it.